`client.Beta.Files.ListAutoPaging` lists the files of a Claude Managed Agents session in the Anthropic Go SDK when `ScopeID` is set to the session ID. The Managed Agents beta goes in `Betas` as `anthropic.AnthropicBetaManagedAgents2026_04_01`. The method returns an auto-paginating iterator: `Next()` advances it, `Current()` yields the file, and `Err()` reports any error once the loop has ended.

```go
files := client.Beta.Files.ListAutoPaging(ctx, anthropic.BetaFileListParams{
    ScopeID: anthropic.String(session.ID),
    Betas:   []anthropic.AnthropicBeta{anthropic.AnthropicBetaManagedAgents2026_04_01},
})
for files.Next() {
    f := files.Current()
    fmt.Printf("%s %q\n", f.ID, f.Filename)
}
if err := files.Err(); err != nil {
    panic(err)
}
```